**The OAuth credential validation endpoint excludes `wag`**

The validation endpoint for OAuth credentials in Claude Managed Agents does not support credentials of type `wag`. That type represents a workload authorization grant, the beta mechanism through which an agent reaches an OAuth-protected MCP server as itself, with no stored secret. To check such a credential, run a session that uses one of the server's tools and inspect the session's events for an `agent.mcp_tool_result` carrying the tool's output.